How many places can a developer send traces of Claude requests? No fixed count applies, even though Anthropic lists 19 partners by name. That list is a subset of the possible destinations and sets no upper limit. A platform outside it works as well, on one condition: it has to accept OTLP, the OpenTelemetry Protocol. OpenTelemetry itself is a vendor-neutral standard with support in most observability platforms, and both the Claude API and the Anthropic SDK can emit traces in it.